# How to run `/subpoena-triage` in the litigation-legal plugin

This guide covers the subpoena-triage skill in the `litigation-legal` plugin of Anthropic's claude-for-legal repository on GitHub.

**1. Start the skill.** It is meant for moments when a user says "we got a subpoena" or "served with a subpoena", or shares a subpoena, a civil investigative demand (CID) or a third-party document request to evaluate. Its argument hint is a path to the document and an optional slug, the name used for the output folder:

```
/subpoena-triage [path-to-subpoena] [--slug=custom-slug]
```

The subpoena can be given by path or dropped into the session.

**2. Know what gets read.** Besides the subpoena itself, the skill tells Claude to load two files:

```
~/.claude/plugins/config/claude-for-legal/litigation-legal/matters/_log.yaml
~/.claude/plugins/config/claude-for-legal/litigation-legal/CLAUDE.md
```

The matter log `_log.yaml` is used to look up related matters and legal hold status. `CLAUDE.md` supplies the landscape (the regulators the company deals with), house privilege conventions and escalation norms.

**3. Find the output.** The triage is written to `triage.md`, and the subpoena is copied or linked beside it, where `[ext]` stands for the file extension:

```
~/.claude/plugins/config/claude-for-legal/litigation-legal/inbound/[slug]/triage.md
~/.claude/plugins/config/claude-for-legal/litigation-legal/inbound/[slug]/incoming.[ext]
```

**4. Follow the hand-off.** The skill's last step points to other commands, each with its own condition:

- `/legal-hold --issue` when no legal hold is in place yet.
- `/matter-intake` when the subpoena's materiality warrants it.
- `/matter-briefing [slug]` when the document is a party subpoena in a matter that already exists.